An unresolved row 9, 11, or 15 placeholder silences further flags for its control in the Compliance API's daily Security posture check. These stand-in records, keyed on the control alone, cover an accepted risk the response omits while `status` is `passed`, `matches_profile`, or `exceeds_baseline` (row 9), a missing `control_failed` attestation (row 11), and an attestation most likely cleared (row 15). Any one of three events resolves such a placeholder: a newer activity arrives, the attestation shows, or two runs in a row fit a different decision-table row.